**Finding a user's group membership in an Inference hooks request**

A policy that treats teams differently needs to know which groups the user behind a request belongs to. With Inference hooks (Claude Enterprise only), Anthropic includes that membership in the frame, the JSON body it posts to your AI security server for a verdict. Each group appears as an object with a `name`, such as `{ "name": "Finance" }`, whether it was made in claude.ai or came from your identity provider. A user with no memberships is represented by `[]`. The list is in the `groups` field of the `actor` object, so you read it at `actor.groups`.